**`agent.custom_tool_use` and `user.custom_tool_result` (Claude Managed Agents)**

`agent.custom_tool_use` is the event that a Claude Managed Agents session emits when the agent calls a custom tool, and it carries the tool's inputs. Anthropic does not execute the tool. Your application reads the event, confirms from its `evaluated_permission` that the call may run, performs the work, and hands the output back in a `user.custom_tool_result` event. The two events are the request and the reply of a client-side tool call.